**If all I change is the model, from Claude Sonnet 5.5 to Claude Sonnet 5.6, and then pin effort to `high`, do I get the same amount of thinking as before?**

Not necessarily. Pinning it is the right first step: the default effort level is `high` on Claude Sonnet 5.5 and `medium` on Claude Sonnet 5.6, so a request that never sets effort drops to `medium` after the switch, and the API returns no error to tell you. Setting `high` explicitly keeps you at that level.

The label doesn't guarantee identical behavior, though. An effort level doesn't mean the same amount of thinking on each model. Test several levels on your own tasks with Claude Sonnet 5.6 and choose from those results.